# Building a progress timeline for scheduled agent work

A timeline that shows what a scheduled Claude Managed Agents job did can be assembled from webhooks, a beta feature (header `managed-agents-2026-04-01`). Each row below comes from a different event.

**Row 1: did a session start?** A scheduled deployment's run ends in one of two events. `deployment_run.succeeded` reports that a session was created. `deployment_run.failed` reports that none was, and the deployment run object holds the error details. On success, fetch the deployment run to get `session_id` (`sessionId` in Java, `sessionID` in PHP, `SessionID` in C# and Go), or subscribe to session events, because the run event does not cover the session's later work.

**Row 2: which threads joined?** `session.thread_created` marks a new multiagent thread. It may be an additional agent called by the session's agent, or a consultation with the session's advisor. `session.thread_idled` marks an agent in that interaction waiting for input. A workflow run produces these two events, and `session.thread_terminated`, for each of its threads.

**Row 3: how many evaluations finished?** Every `session.outcome_evaluation_ended` stands for the outcome evaluation of a single iteration completing.

**Row 4: did spending stop the work?** `session.budget_reached` shows that the session reached its budget and paused. One budget value yields at most one such event. A timeline can still show it twice if the budget was changed in between, because a change re-arms the event.

**Row 5: was the session edited?** `session.updated` signals a change to session properties, such as its name or configuration. Fetch the session again to refresh the timeline's heading.